The header value `user-profiles-billing-2026-10-01` is required on Claude API requests that include the `billing_policy` field, and on no others. It is the beta header of Linked billing, a Claude Platform OAuth feature with which an app chooses, request by request, whether its own organization or a linked customer's Claude organization pays. A request that your back end sends without `billing_policy` doesn't need this header. Because the feature is in beta, its endpoints, parameters and behavior can change.

```text
user-profiles-billing-2026-10-01
```